**Slack Instant Summaries**

Instant Summaries is a Slack AI feature enhanced by Claude models. It delivers prompt conversation summaries of channels and threads. Each summary highlights key decisions and action items and is tailored to the user. Anthropic's customer case study on Slack, a Salesforce company, lists Instant Summaries among the features that make organizational knowledge readily accessible and actionable.